Jonas's script that launches on-demand Claude Code pods already refuses to run when the network policy is missing. He has just added a second, block-everything policy and wants the script to notice if that one disappears too.

In Kubernetes, after applying `claude-runner-default-deny` for Claude Code self-hosted runners behind the self-hosted Agent Proxy (public beta), he adds that name after the policy name in his `spawn-runner` hook's policy check:

```bash
timeout 10 kubectl -n claude-runners get networkpolicy claude-runner-egress claude-runner-default-deny >/dev/null || { echo 'egress policy check failed or timed out' >&2; exit 1; }
```

The hook exits with a retryable status when the check fails. Because policies add up, Jonas also checks that no other policy allows these pods more, including his network plugin's own policies and cluster-wide ones. Outside Kubernetes, this step is skipped.